Anyone who held API keys before expiration dates became available saw no change to those keys. The choice of an end date appears at key creation, so it concerns keys being made rather than keys already issued. This is how the introduction of expiration dates for API keys in the Claude Console treated earlier keys: they remained unchanged.